`ModelListPage` is the page object that a C# program gets once it awaits `client.Models.List()` in the Anthropic C# SDK for the Claude API. The call itself returns `Task<ModelListPage>`, and that task is not directly async-enumerable, so `await foreach` cannot be applied to it. The working pattern awaits the task first and then iterates the page's `Items`, which hold one page of results.

```csharp
var page = await client.Models.List();
foreach (var m in page.Items)
{
    Console.WriteLine(m);
}
```